**How long do risk detection reviews live?**

*Terse question: self-hosted Claude Managed Agents. What's the lifetime of a risk detection review, and is it tied to its session?*

Reviews have no expiry by default, and they are independent of the session. Your database keeps a review even after you delete the session that it covers.

To age out reviews and past checks, set `risk_detection.retention_age` in the server's settings file and apply the change. Its environment variable is `CMA_RISK_DETECTION__RETENTION_AGE`, but Docker Compose and Kubernetes deployments must use the file. The setting has no default value, and without one nothing is deleted. Choose carefully, because the deletion is irreversible and starts about a minute after you apply the change.